One business can have two kinds of end customer on the Claude API: those who use the product it built and those who buy API access from it. Their user profiles, created with `POST /v1/user_profiles`, are registered differently. Product users need nothing extra and receive the default `application`. Buyers of API access are marked `"passthrough"`. The field that holds this choice is `access_type`, shown here in Python:

```python
product_user = client.user_profiles.create(name="Example Corp")
api_buyer = client.user_profiles.create(name="Sample Ltd", access_type="passthrough")
```